Whose organization should be connected first when an app's back end is being built to charge Claude API requests to its customers? The answer is a test customer. That is where Anthropic's walkthrough begins, and it goes through linking a customer and billing requests to them. The walkthrough is titled "Link and bill a customer", and the feature is Linked billing, which belongs to Claude Platform OAuth. Claude Platform OAuth is a Beta Service that may be unsuitable for production, and its endpoints, parameters and behavior may shift while the beta lasts.